# Scheduled task (Claude Desktop on 3P)

A scheduled task in Claude Desktop on third-party (3P) is a prompt saved together with a schedule, for example every weekday at 8:00 AM. Users create one on the **Scheduled** page, which exists in both the Claude tab and the Code tab. At each scheduled time the app opens a new session and runs the prompt there, whether or not the user is present. A recurring task can start up to ten minutes late. Turning on **Run at the exact time** for the task, on the Claude tab's **Scheduled** page, removes that delay.